**Q: We use custom roles on Claude Enterprise. "User-created skills" is on, yet one colleague can't create skills. And if I turn it off, does a role with the right permission override that?**

Your colleague's role probably lacks the **Create skills** capability. When **User-created skills** is on, Enterprise plan users on custom roles still need that capability on their role.

A role doesn't override the organization setting, though. **User-created skills**, found in the "Policy" tab of Organization settings > Plugins & skills, is the main switch. When it's off, users can't create or upload their own skills whatever their role allows. Owners can still provision skills for the organization while it's off.